Scrolling through the prompt file takes a while at a restaurant supply wholesaler. It lists 31 ticket types, from fryer warranty claims to linen reorders, and each addition brings more sample messages for the single Claude API call that sorts everything.

With 20+ intent categories, consider cascading routing as an alternative, because the examples needed grow with the number of classes and can make one prompt unwieldy. The build has two steps. First, organize the intents in a taxonomic tree, with broad groups above specific types. Second, create a series of classifiers at every level of that tree, so a ticket passes from a broad decision to a narrower one. The wholesaler might branch first into equipment, deliveries and accounts. Multiple classifiers can increase latency, so Anthropic recommends Haiku, the fastest model, for this design; `claude-haiku-5-5` is a Haiku model.